**`ActionsManager.getTemplateLogs()` is a stub**

`getTemplateLogs(templateId, limit = 50)` is declared on the TypeScript `ActionsManager` class in the email-agent demo of anthropics/claude-agent-sdk-demos (Actions Specification v2) to fetch execution logs for one action template, but it has no working body and always resolves to an empty array. A real version would read the JSONL log files and filter entries by `templateId`, much like `ListenersManager.getListenerLogs()`.

```typescript
async getTemplateLogs(templateId: string, limit: number = 50): Promise<ActionLogEntry[]> {
  return [];
}
```